After **Refresh** on a linked cloud account, the Verification Portal may report: “The Claude Platform organization on this account is already managed under another Verification Portal profile”. The refresh hasn't linked that organization, and you have a choice of two responses. You can sign in as an admin of the Claude Platform organization that the message refers to. Alternatively, you can contact Anthropic support at https://support.claude.com/en/articles/9015913-how-to-get-support.